Elena wrote a small approval function that decides which tool calls Claude Code may run in her automation. It worked until her administrator turned on a setting for unattended sessions. Now her function is never called, and the calls it used to approve are refused.

That setting is `permissions.denyInsteadOfPrompting`, available in Claude Code v2.1.319 or later, which denies calls that would otherwise prompt. While it is on, Claude Code doesn't ask permission hosts, meaning a `canUseTool` callback like hers or a `--permission-prompt-tool`. To approve calls from code, she moves her logic into a `PermissionRequest` hook and answers from there. Setting the key to `false` herself won't restore the callback, because `false` equals unset and the managed `true` still applies.

The hook doesn't see everything. Some calls are denied before any hook is asked, such as `rm -rf ~` in `auto` mode when no ask rule covers it.